Running a listening test on text-to-speech audio involves knowing when one should be run and how to run it, and it involves tools for carrying out the study. A skill with that knowledge comes together with the Woodstitch tools, provided over MCP (Model Context Protocol), in a single Claude marketplace plugin. That plugin is Woodstitch — Human TTS & Voice AI Evals, whose tests are judged blind by paid human listeners.